A solo general counsel at a private company keeps her subsidiaries' filing dates scattered across emails and wants them in one place that she controls. The entity-compliance skill in the corporate-legal plugin (from the GitHub repository anthropics/claude-for-legal) builds that place. Its initialise mode runs when `/corporate-legal:entity-compliance` is called with no flag or with `--init`. It loads the entity table and confirms filing requirements for each entity and jurisdiction. In the last step, the skill tells Claude to generate a tracker file holding all entities and their calculated filing requirements:

```
~/.claude/plugins/config/claude-for-legal/corporate-legal/entities/compliance-tracker.yaml
```

The design is deliberately lightweight: she owns the YAML file, Claude updates it on command, and she exports it when she needs to share it. The deadlines in it are reference only and should be confirmed with her registered agent or the Secretary of State.